Unreal Engine Skills, the Claude Code plugin that controls Unreal Editor through the Model Context Protocol, supports project-specific Agent Skills. According to its claude.com marketplace listing, these skills override the plugin's defaults, and their stated use is custom studio workflows. A studio can therefore supply skills for a given project that take precedence over the default behavior.